**How much larger do pod limits get with files in the sandbox?**

Expect each sandbox pod's limits to grow by 128 MiB of memory and half a CPU (0.5) when a self-hosted Claude Managed Agents deployment on Kubernetes moves attached files in and agent outputs out. The increase comes from the additional container that does the copying for the preview Files API. A Kubernetes sandbox pod can't transfer files in either direction without that container.